Sending a request to Claude Opus 4.8 without any thinking configuration produces a response with no thinking, since off is the starting state for this model. Nothing switches it on implicitly. To have the model think, the developer opts in to adaptive thinking by including this setting in the Claude API request:

```text
thinking: {type: "adaptive"}
```